To switch existing hookify rules on or off through an interactive interface, the hookify plugin offers its configure command. A rule in hookify is a markdown file with YAML frontmatter that names a pattern and a message to display on a match. The command's description reads "Enable or disable hookify rules interactively". Its definition is the file `plugins/hookify/commands/configure.md`, kept in the anthropics/claude-plugins-official repository that Anthropic publishes on GitHub.